Every Sunday, a wedding-photography platform captions the weekend's galleries by handing Claude one large bulk job. After moving the job to a new workspace, the developer wants colleagues to be able to read those requests in review.

That workspace is on Enterprise Frontier Safeguards (EFS), in beta on Claude Platform, where the Batch API has limits. The team can't review batch requests, because batches have no Transcript, the readable copy of a prompt and response. Batches also aren't eligible for Zero Data Retention: Anthropic stores their prompts and responses outside the customer's bucket for up to 29 days. Some organizations can't use the Batch API in an EFS workspace at all. The alternative is the same in both situations: send each caption request on its own through the Messages API, which EFS covers in that workspace.